**Q: Converting an old Claude MCP connector config that had `"enabled": true` plus `"allowed_tools": ["tool1", "tool2"]`. I just copy that `true` into `default_config.enabled`, right?**

No, set it to `false`. An allowlist in the current format turns the Model Context Protocol (MCP) server's tools off by default and then enables the chosen ones by name in `configs`. That holds even though the deprecated `tool_configuration.enabled` was `true`. The MCPToolset for the Messages API `tools` array looks like this:

```json
{
  "type": "mcp_toolset",
  "mcp_server_name": "example-mcp",
  "default_config": { "enabled": false },
  "configs": {
    "tool1": { "enabled": true },
    "tool2": { "enabled": true }
  }
}
```

Remove `tool_configuration` from the server entry too, and switch the beta header from `mcp-client-2025-04-04` to `mcp-client-2025-11-20`.